**Q: I recall that the long-run growth rate in a terminal value shouldn't beat GDP growth. Is that what Anthropic's initiating-coverage skill says?**

You recall correctly. The skill's valuation reference, in the equity-research plugin of Anthropic's financial-services repository, calls this approach the perpetuity growth method, one of its two ways to set terminal value in a discounted cash flow model:

```
Terminal Value = FCF(final year) × (1 + g) / (WACC - g)
```

FCF is free cash flow, WACC is the weighted average cost of capital, and g is the perpetual growth rate. The reference puts g at typically 2-3%, not exceeding GDP growth. It says to use this method when the company has reached stable, mature growth.